**One session needs an extra skill**

An existing agent fits the job, but today's run involves spreadsheets and calls for a different skill list. Claude Managed Agents (in beta under `managed-agents-2026-04-01`) handles this at session creation. The same route changes the model, system prompt, tools or MCP servers for that single session. In CreateSession, `agent` is passed as an object whose `type` is `agent_with_overrides`, with an `id` and, optionally, a `version`.

```json
{
  "agent": {
    "type": "agent_with_overrides",
    "id": "agent_def456",
    "version": 4,
    "skills": [{ "type": "anthropic", "skill_id": "xlsx" }]
  },
  "environment_id": "env_abc123"
}
```